Hoping to keep things simple, the developer of a résumé-feedback site planned to admit any identity token addressed to the right recipient and check nothing else. That single check is not enough for keyless Claude API access.

A federation rule in Workload Identity Federation offers four matchers for an incoming JWT, usable in any combination:

- `subject_prefix`: an exact match such as `system:serviceaccount:prod:worker`, or a prefix match with a trailing `*`.
- `audience`: an exact value.
- `claims`: a map of exact claim values.
- `condition`: a Common Expression Language (CEL) expression for complex logic.

At least one of `subject_prefix`, `claims` or `condition` must be set, so `audience` cannot stand alone. The developer can keep the audience check and add the worker's subject. Anthropic accepts the JWT only when all configured matchers pass, so a token with the right subject and the wrong audience is rejected.